The `system` field of a Claude API request counts as content already sent once a conversation is under way, so rewriting it midway can restart the prompt cache. A restart means the prefix is processed again and the time to first token loses the benefit of a cache read. New instructions have an append-only route: a mid-conversation system message, which is added to the conversation while `system` keeps its original text.